The contractor who wired a bakery franchise's ordering server to Claude has moved on, and the owner's developer wants a fresh connection secret. The contractor had pasted the original into the cluster by hand.

This is an MCP tunnel on Claude Platform (research preview), installed with the Anthropic Helm chart without programmatic access (`setup.enabled: false`). Open the tunnel's detail page in the Claude Console, click **Rotate token**, then store the new value and restart the Deployment:

```bash
kubectl -n mcp-tunnel create secret generic mcp-tunnel-token \
  --from-literal=tunnel-token='eyJ...' --dry-run=client -o yaml | kubectl apply -f -
kubectl -n mcp-tunnel rollout restart deploy/mcp-tunnel
```

Timing matters, because the click invalidates the current token immediately. Between that moment and the end of the rollout, a pod that restarts with the old token, whether from eviction, a node drain, or running out of memory, cannot reconnect. Update the Secret promptly.